Marcus earned his best law school grades by going deep on one clever argument, and he plans to write his bar essays the same way, even if it means skipping smaller issues. The bar-prep-questions skill, part of the law-student plugin in Anthropic's claude-for-legal repository, grades by a different standard. In its words, "Bar grading is about competence, not brilliance." The skill holds that an answer which is complete, organized and accurate passes, and that a brilliant answer with gaps does not. That view shows in the feedback Claude is told to give on a practice essay, which counts the issues spotted and lists each missed one as points left on the table. For Marcus, the skipped issues would appear on that list.